Once your function has produced a string such as `"Tokyo: 18°C, clear"`, a Python client for Claude Managed Agents (beta) has to get it back to the session. The function's arguments came from `event.input` on the `agent.custom_tool_use` event, and that event's `id` identifies the call being answered. Wrap the string in a list of content blocks, put the `id` in `custom_tool_use_id`, and send the result with `client.beta.sessions.events.send`. The event you have built is a `user.custom_tool_result`.

```python
reply = {
    "type": "user.custom_tool_result",
    "custom_tool_use_id": event.id,
    "content": [{"type": "text", "text": result}],
}
client.beta.sessions.events.send(session.id, events=[reply])
```